Copying a court's exact words into a brief shows a student what the case says, which differs from composing the brief on the student's behalf. On that distinction, `/law-student:case-brief` permits Claude to fill the Facts, Holding and Reasoning slots with verbatim court language, provided the student has pasted the text of the case. The permission holds in either of the two modes, drill-me and explain-to-me, that this skill from Anthropic's claude-for-legal law-student plugin offers.